For her team's internal runbook, Yuki is matching Claude Code connection failures by exact text. Her list keeps missing cases: one colleague reports `ECONNREFUSED`, another `ConnectionRefused`, and a third sees a code nobody has met before.

Claude Code's connection messages vary in three ways. First, one message can carry more than one code. `Connection refused` can show `ConnectionRefused` or `ECONNREFUSED`, and `Can't reach the API server` can show `ENOTFOUND` or `FailedToOpenSocket`. Second, a code that Claude Code doesn't recognize appears as `Unable to connect to API` followed by that code in parentheses. Third, versions before v2.1.227 used that generic wording for each of the coded messages, for example:

```text
Unable to connect to API (ECONNREFUSED)
```

Yuki's runbook should list both codes under each of those messages and ask for the Claude Code version when the generic wording appears.